One configuration file drives every job at a fantasy football stats site. It switches thinking off globally and lets each job choose how hard Claude Opus 5 works. Headline jobs at `low` succeed, while the season projection job at `max` fails each time with a 400 error.

The two settings conflict. Claude Opus 5 has thinking on by default, and it can be disabled only when the effort parameter, which controls how much the model thinks, is `high` or below. Sending this setting together with effort `xhigh` or `max` returns a 400 error:

```text
thinking: {"type": "disabled"}
```

Two fixes are valid for the projection job. The developer can drop the disabled setting so that thinking stays on at `max`, or keep thinking disabled and reduce effort to `high` or lower.